**I'm assuming `system.md` in the commerce-agents Managed Agents folder is a byte-for-byte copy of the shopping agent's normal prompt. Right?**

Not quite. In Anthropic's commerce-agents repository, `system.md` is derived from `shopping_agent.prompt.build_static_system`, and its header lists what differs from that function's prompt, so read the header to see the changes. The file sits beside the manifest, `shopping-agent/agent.yaml`, inside the `shopping-agent/managed-agents` directory. That manifest is the definition of the hosted shopping agent on the Managed Agents API (beta). It sets the model and effort and declares 5 skills, 13 storefront tools and 7 presentation tools. The storefront tools come from the MCP server your business hosts, and the presentation tools are custom tools your app executes.